The progress spinner in a real-estate listing writer keeps turning. The app waits for either a finished description or an error, and for one job neither arrives. The agent normally consults saved notes about each broker's style.

Those notes are a memory store, which the SDK's `EnvironmentWorker` (Python, TypeScript or Go) mounts under `/mnt/memory` when it claims work in a Claude Managed Agents self-hosted environment (beta). If the store can't be mounted at claim time, the worker fails the work item. The session emits no error event, and it sits `idle` with stop reason `requires_action`.

An app that listens only for errors will miss this failure. The recognizable pattern is `idle` plus `requires_action` with no error event, shortly after a claim. The worker's log holds the reason. Once the host is fixed, sending `user.interrupt` re-queues the work, and the next claim retries the mount.